`survey:master` and `survey:read:admin` are the two scopes in the Survey Management category of Zoom's classic OAuth scopes. As recorded in `classic-scopes.md`, part of the Zoom plugin in Anthropic's knowledge-work-plugins repository, each is described as "View survey information". Their associated APIs are also identical, four in each case: "Get surveys", "Get survey info", "Get survey instances" and "Get survey answers".